**How can I find out which services Claude can reach from our Slack channel? And can I add one myself while I'm there?**

You can check, but you can't change it in that spot. Open the channel's Claude Tag Configure page, using the **Configure** link in the footer of a Claude reply or `@Claude !configure`, and go to the **Tools and access** tab. **Connections** lists the services Claude can reach from this channel, and the tab also shows any allowed domains. Both lists are view-only on the Configure page. A channel's connections, such as GitHub or Drive, are set by an admin. If Claude says it can't reach something in the channel, the channel likely wasn't granted that access.